**How to prepare an app for Claude Opus 5.6 or Claude Sonnet 5.6 structured outputs**

Anthropic's claude.com changelog announced on Dec 21, 2026 that structured outputs on Claude Opus 5.6 and Claude Sonnet 5.6 no longer come with a guaranteed schema match. A schema is the structure a developer specifies for the output. These models use Structured Outputs v2, and Anthropic's advice to API developers was to update the app first and switch models afterward. The steps below follow that order.

1. **Find the affected calls.** Look for every place the app uses JSON outputs, then every place it uses strict tool use. Both lose the guarantee under Structured Outputs v2, so reviewing only one of them leaves the job incomplete.
2. **Handle the new stop reason.** A stop reason reports why a response ended. Add a path for `schema_enforcement_failed`, the value that marks a response unable to match the schema.
3. **Handle the Amazon Bedrock error.** At the date of the announcement, Bedrock returned a 400 error for a schema mismatch in place of the stop reason. Anthropic described this as the behavior "for now."
4. **Confirm that both paths exist.** The changelog entry said apps need to handle the stop reason and the 400 error alike.
5. **Switch models last.** Move to Claude Opus 5.6 or Claude Sonnet 5.6 once the updated handling is in place.